**Q: I thought any Admin API key could point `organization_id` at a sibling org when listing connector requesters. Mine returns 404. Why?**

Reading another organization is reserved for one kind of key. On List Connector Request Requesters, in the beta Connectors API for Claude Enterprise organizations, only a `read:compliance_org_data` or `read:org_audit` key created for all of a parent organization's linked organizations can target a child organization. Every other key may put only its own organization's ID in `organization_id`, and naming a different organization produces the 404 you're seeing.

The reverse case is also worth knowing. Although `organization_id` is an optional parameter, a key that has no organization of its own must include it on every call to `GET /v1/organizations/connector_requests/{directory_connector_id}/requesters`.